The cold-start-interview skill of the employment-legal plugin (anthropics/claude-for-legal) requires a review step before Claude writes the configuration. Claude is to list any questions that were skipped or answered with placeholders, ask whether the user wants to fill them now or leave them as placeholders, and wait for the answer. It must never write a configuration with silent gaps. The skill also limits its LIMITED DATA flag to documents the user chose to skip; the flag does not apply to questions the interview skipped on them.